**A vocabulary of key operations for CMEK on Claude Platform**

A customer-managed key (CMEK) is a key in your own AWS KMS, Google Cloud KMS or Azure Key Vault that Anthropic uses to encrypt your data. Organizations get access through Enterprise Frontier Safeguards (in beta) or Enterprise Data Controls. The verbs below sound similar and have very different effects.

**Attach.** An Organization Admin selects the key for a workspace in the Claude Console. The link is permanent: the key can be neither detached nor swapped.

**Rotate.** The key material changes while the key stays the same key. Rotation is supported, and nothing in the Claude Console has to be edited.

**Replace.** A different key takes over the job. On Claude Platform an existing workspace can't accept one, so replacing means creating a new workspace with the new key and moving traffic there.

**Revoke or disable.** Anthropic loses the use of the key. Once the key stops working, whatever it protects can't be decrypted by Anthropic. The data isn't deleted, and reads that already happened aren't undone.

**Re-enable or restore access.** These are the only ways back from a revoked or disabled key, and they return Anthropic's ability to decrypt the protected data. They don't replay traffic: a request that failed while the key was off isn't retried, so an application that still needs the result has to send it again.

**Delete.** The key is removed, and this can't be undone. It differs from disabling in exactly that respect, since a disabled key can be switched back on.

A quick test separates rotation from replacement: if the workspace will still point at the same key afterward, the Claude Console needs no change, and if it won't, a new workspace is required.